A DevOps engineer has cloned Anthropic's anthropics/financial-services repository. Her ticket says to get the agent that reviews fund valuation packages running, and she needs to know which settings to supply and which command to run.

The Valuation Reviewer managed-agent template needs two environment variables, `ANTHROPIC_API_KEY` and `PORTFOLIO_MCP_URL`, followed by one script. From the directory `managed-agent-cookbooks/valuation-reviewer`, she runs:

```bash
export ANTHROPIC_API_KEY=sk-ant-...
export PORTFOLIO_MCP_URL=...
../../scripts/deploy-managed-agent.sh valuation-reviewer
```

The dots are placeholders for her own values. The path begins with `../../` because it is written relative to the template's directory, two levels below the repository root. According to the cookbooks README, the deploy script uploads skills, creates the leaf workers, and calls `POST /v1/agents` with the resolved config. The argument `valuation-reviewer` is the slug that selects this template.